`GET /v1/skills/{skill_id}/versions` is the List Skill Versions endpoint of the Claude API. It returns the versions that belong to a single skill, and the skill is chosen by placing its identifier in the `{skill_id}` segment of the path. The HTTP method is GET. Results come back in pages, with the versions in a `data` array.

```
GET /v1/skills/{skill_id}/versions
```